Keeping Anthropic's Java dependencies in step is simple for Claude API version `2026-10-21`, since the core SDK and its companion artifacts share a version. Once `com.anthropic:anthropic-java` is set to 3.0.0, look through the build for `anthropic-java-aws`, `anthropic-java-bedrock`, `anthropic-java-foundry`, `anthropic-java-google-cloud`, `anthropic-java-mcp` and `anthropic-java-vertex`, and raise each one found to 3.0.0 as part of that change. Bedrock needs a check first: `2026-10-21` is available there only for Claude 4.7 and later models, so calls to older models keep their SDK version.